A ceramics seller sees one mug design selling fast and wants a week of posts featuring it, without having checked how many are left on the shelf. The content-strategy skill in Anthropic's Small Business plugin lists this as a gotcha about inventory constraints. A product may be selling quickly, but if stock is low, a hard push could cause stockouts and frustrated customers; the aim is to drive sales, not broken customer experiences. Where its bad example says "Push widgets harder," its good example notes that inventory is down to 5 units and has Claude raise a flag: "Before pushing, confirm inventory. Consider promoting a similar alternative or pausing until restock."